A fitness studio's class-description agent occasionally publishes a blurb that trails off. The publishing step fires whenever a turn looks complete, and the Python check on the parsed idle event is this:

```python
refused = idle_event["stop_reason"]["type"] == "refusal"
```

The agent runs on Managed Agents, where a safety classifier can refuse a turn. This behavior is always on, with beta status on the Claude API and Claude Platform on AWS. The refused turn ends with `session.status_idle`, but its `stop_reason.type` can be `"end_turn"`. The line above then reads a declined turn as a completed one.

Adding the second field closes that gap:

```python
details = idle_event.get("stop_details") or {}
refused = (
    idle_event["stop_reason"]["type"] == "refusal"
    or details.get("type") == "refusal"
)
```

The stop reason test stays in place, because `stop_details` can be `null` on a refused turn too.